A greeting-card shop prototyped its verse generator in Python and is now porting it to the PHP storefront. The developer wants to know what has to carry over. A basic Messages API request passes three things: a model, a maximum token count and a list of messages. The Python SDK version is:

```python
message = client.messages.create(
    model="claude-opus-5-6",
    max_tokens=1024,
    messages=[{"role": "user", "content": "Write a birthday verse."}],
)
```

The token limit changes spelling between Anthropic SDKs. It is `max_tokens` in Python, TypeScript and Ruby, `MaxTokens` in C# and Go, `maxTokens` in PHP, and `.maxTokens(1024)` on Java's `MessageCreateParams.builder()`. The PHP SDK port, again on Claude Opus 5.6 and with `Model` imported from `Anthropic\Messages\Model`, becomes:

```php
$message = $client->messages->create(
    model: Model::CLAUDE_OPUS_5_6,
    maxTokens: 1024,
    messages: [['role' => 'user', 'content' => 'Write a birthday verse.']],
);
```